**Which Cookbook RAG pipeline reached 0.79 end-to-end accuracy?**

An end-to-end accuracy of 0.79 over 100 questions, with retrieval averages of 0.7142 for recall, 0.4533 for precision, 0.5546 for F1 and 0.7733 for MRR (Mean Reciprocal Rank), was recorded for Level 2, summary indexing, in the Claude Cookbook guide on Retrieval Augmented Generation. The figures come from the guide dated July 2, 2024, where the judge was Claude 3.5 Sonnet and the answering model was Claude 3 Haiku. Anyone repeating the evaluation with current models should expect the absolute numbers to change.